**First-use consent for an iOS simulator**

The consent prompt in Claude Code Desktop's iOS Simulator pane (public beta on macOS) appears the first time Claude uses a given simulator and asks you to allow it. Your consent covers two things for that device: controlling it and taking screenshots of it. In Bypass permissions mode, the app might not ask. To take Claude's simulator tools away, turn off simulator access in the desktop app's settings.